# Forks and Ordinary Subagents in Claude Code

A subagent in Claude Code is an AI assistant that handles a task in its own context window and hands a result back. A fork is one kind of subagent: it begins as a copy of the conversation that launched it, called the parent conversation. The two kinds differ in four respects.

**Starting context.** A fork receives the full conversation history. A non-fork subagent begins with a fresh context that holds the prompt passed to it, so background from earlier messages has to be written into that prompt.

**System prompt and tools.** These match the parent's exactly in a fork. A non-fork subagent takes them from its definition file, filtered for background runs.

**Model.** Whatever model the parent conversation uses, the fork uses too. The model of a non-fork subagent is chosen by the subagent model order instead.

**Prompt cache.** A fork shares the parent's prompt cache, and a non-fork subagent keeps a separate one.

The cache difference follows from the system prompt and tools difference. Since the fork's system prompt and tool definitions are identical to the parent's, its first request can reuse what the parent has already cached. For a task that needs the same context as the parent conversation, a fork therefore costs less than a fresh subagent.

Forking has a depth limit: a fork can't spawn further forks. If a job calls for several forks, they can't be arranged as a tree in which one fork launches the next. In the other direction, a fork's tool calls stay out of the parent conversation, and only its final result comes back.